A team can receive a forwarded email with an AI analysis placed above the original text and the priority shown at the start of the subject line. In Anthropic's email-agent demo, the action handler fetches the message, obtains the analysis from `context.callAgent`, sends the forward, and afterwards marks the original with `context.addLabel(emailId, "FORWARDED")`. The action-creator skill in claude-agent-sdk-demos calls this pattern Email Forwarding with Enhancement.

```typescript
await context.sendEmail({
  to: "team@company.com",
  subject: `[${priority}] ${email.subject}`,
  body: `AI Analysis:\n${analysis}\n\nOriginal:\n${email.body}`
});
await context.addLabel(emailId, "FORWARDED");
```